**Questions and answers: Swagger's documentation tools for Claude**

*Where is Swagger listed, and how is it described?*
It appears in the Claude marketplace on claude.com, where an "Add to Claude" option accompanies the tagline "Build, govern, and document APIs." The entry says that users work with both their APIs and their documentation through natural conversation. The questions below concern the documentation side.

*Which tools deal with documentation portals themselves?*
There are four. Two have names for reading, `list_portals` and `get_portal`, and two have names for making changes, `create_portal` and `update_portal`.

*How do the portal product tools differ?*
The listing names portal products separately from portals and gives them seven tools. Four repeat the portal verbs: `list_portal_products`, `get_portal_product`, `create_portal_product` and `update_portal_product`. Three have no counterpart among the portal tools: `delete_portal_product`, `publish_portal_product` and `list_portal_product_sections`.

*What is listed for tables of contents?*
Swagger's entry has three such tools, `create_table_of_contents`, `list_table_of_contents` and `delete_table_of_contents`. No tool named for updating a table of contents is on the list.

*And for individual documents?*
The pair `get_document` and `update_document` is listed. These two are the only tools with "document" in their names.

*How many documentation tools does that make?*
Four for portals, seven for portal products, three for tables of contents and two for documents add up to sixteen.